**No task row while Claude waits on an MCP call**

Claude Code is waiting on a tool call in VS Code or the desktop app, yet no row shows for the MCP task (a long job run by the Model Context Protocol server), or the tool fails outright. One of several causes to check is your environment settings, such as the `env` entry of `settings.json`. Delete the offending variable and open a fresh session afterward. The two values to look for are `CLAUDE_CODE_DISABLE_MCP_TASK_BACKGROUND` set to `1` and `CLAUDE_CODE_MCP_AUTO_BACKGROUND_MS` set to `0`.